The funding-digest skill in the S&P Global plugin (anthropics/financial-services repository) defines a fixed top-to-bottom layout for its one PowerPoint slide. A header reading "DEAL FLOW DIGEST" comes first and carries the period, the sectors and the date. Under it sits a row of four stat cards, which are large-number callouts. Key Takeaways follow, each with a company logo, and then a Top Deals table. The slide ends with a footer holding a line that credits the data provider, S&P Global Capital IQ, and the AI disclaimer.